The address `127.0.0.1:8200/mcp` is where the storefront tools of `anthropics/commerce-agents` become available once the reference MCP server is running. Host, port, user id, session id and memory file each have an environment variable, in that order `STOREFRONT_MCP_HOST`, `STOREFRONT_MCP_PORT`, `STOREFRONT_MCP_USER_ID`, `STOREFRONT_MCP_SESSION_ID` and `STOREFRONT_MCP_MEMORY_FILE`. The program listening there is storefront-mcp-server, launched by running its script with Python:

```bash
python shopping-agent/managed-agents/storefront-mcp-server/storefront_mcp_server.py
```